**Any privacy conditions Otter set before adopting Claude?**

Yes. One of Otter's requirements was zero data retention with Anthropic. Richard Tasker, Director of Product Management at Otter, described it in Anthropic's case study on the AI Meeting Assistant: "The Anthropic team was really accommodating in working with us. One of our requirements was zero data retention with Anthropic, which they agreed to—that was key for us." The case study ranks privacy and security requirements as equally crucial to Otter's choice, alongside the larger context window that helped with long meeting transcripts. Tasker's account concerns a term that Otter asked for and Anthropic accepted in their own arrangement.